**I invent fresh tag names for every Claude prompt and never put one tag inside another, since I heard nesting confuses models. Good habits?**

Both are worth changing. For current Claude models (Claude 4.6 and later, Claude Haiku 4.5), the first best practice for XML tags is to use consistent, descriptive names across your prompts. If background material is `<context>` in one prompt, call it `<context>` in the next.

The second is to nest tags when content has a natural hierarchy. A set of documents is the standard case: one `<documents>` wrapper, with each item inside `<document index="n">`, where `n` is its number.

```xml
<documents>
  <document index="1">...</document>
  <document index="2">...</document>
</documents>
```